A credit analyst reading an annual report notices that the company never states its EBITDA. He wonders whether the spreadsheet of past profits will simply leave that row blank.

It will not under Task 2 (Financial Modeling) of the initiating-coverage skill in Anthropic's anthropics/financial-services repository. If EBITDA is not disclosed, the skill tells Claude to calculate it as EBIT plus D&A (depreciation and amortization).

That row belongs to the "Historical Income Statement" sheet, built for public companies over 3-5 years. The sheet covers revenue (total, and by segment if disclosed), cost of revenue, gross profit, and operating expenses broken out into R&D, Sales & Marketing and G&A. It continues with EBITDA, EBIT (operating income), interest expense or income, other income or expense, pre-tax income, income tax and tax rate, and net income. EPS and shares outstanding both appear in basic and diluted form.